**Faster fraud checks are good for the bank, but I'm curious whether Inscribe says its tools help people who normally struggle to get approved for credit. Does it make that case?**

It does. Anthropic's case study on Inscribe says the company's AI tools, which run on Claude, expand access to financial products for underserved populations by reducing reliance on traditional credit metrics. Conor Burke, Inscribe's CTO and co-founder, framed this as work in progress: "We're working towards increased fairness in financial services, opening doors for thin-file, unbanked, and credit-invisible individuals who are creditworthy but often overlooked." Inscribe builds AI Risk Agents that automate fraud detection, document verification, and risk analysis for banks and fintechs.